**Our company has accounts on both Google Cloud and Azure. What are the Claude products called on each, and who operates them?**

Google Cloud has two offerings whose names differ only in the parenthetical. Claude Models on Google Cloud (Anthropic managed) is operated by Anthropic, and Claude Models on Google Cloud (Google managed) is partner-operated. On Microsoft Azure, Claude is offered through Microsoft Foundry, which is an Anthropic-operated platform. That gives you an Anthropic-operated choice on either cloud, plus a partner-operated choice on Google Cloud. Each platform has its own feature availability and timing, so check the specific offering rather than assuming that the two Google Cloud options match.